Everything worked in the trial run, then broke in the real one. An engineer at a wedding-planning app had tested keyless GitHub Actions access to Claude against the organization's Default Workspace. After she pointed the same setup at a new workspace, the job could no longer trade its GitHub token for access.

In workload identity federation on Claude Platform, a rule maps an issuer's tokens to a service account within a workspace, and token exchange needs the service account to be in that rule's workspace. A service account is already in the Default Workspace, so the step is skipped there. For any other workspace, the Admin API adds it, here in Python with `sa` as the service account:

```python
client.beta.organization.service_accounts.workspaces.add(
    sa.id, workspace_id="wrkspc_...", workspace_role="workspace_developer"
)
```

`workspace_id` is the one set on the rule. Service account endpoints reject API keys and need an `org:admin` OAuth token in `ANTHROPIC_AUTH_TOKEN`.